**Q: Does every push throw away a Claude Approvals classifier's answer?**

Not always. A push that changes the diff can start a new run, but Claude Approvals (public beta on Team and Enterprise plans) can still count an earlier answer in two situations. The first is any case listed under the `reuse` key, which says what continues to count after a push. The second is a push that changes only covered files whose rules don't name the classifier.

Commit messages add an exception in the other direction. They are among the things a `repo/` (custom) classifier run can read, and after a run that read them, any push can start another run. Each run that calls a model is billed to your organization's usage credits.